**Does a message from Anthropic get updated after it is sent?**

If your organization received a request from Anthropic to respond by a date, you don't need to check that same message for later revisions. Once Anthropic has sent it, it remains unchanged, and the same is true of a warning or a question. This holds for every review notice in the beta Compliance endpoints of the Claude API, where such a message is a `BetaComplianceReviewNotice` that the Get Review Notice endpoint reads by ID.